**Q: Our traces look flat. The Anthropic SDK's spans aren't under our request handler's span, and in our Go service the spans from inside a tool aren't under the tool span either. Ideas?**

For the first problem, make the SDK call from inside one of your own OpenTelemetry spans, so that the SDK's span has a parent to nest under.

The second problem has a Go-specific fix. The tool runner, the SDK component that executes tool uses, passes a `ctx` to your tool. Start the tool's spans from that `ctx` so they nest under the tool span.

For either symptom, also review how you set up and registered the tracer provider, the object that creates spans and passes them to your exporter.